**Getting and waiting for a RelativityOne workspace creation job**

For RelativityOne workspace creation jobs, Claude users have one tool named for getting a job and another named for waiting on it: `relone_get_workspace_create_job` and `relone_wait_for_workspace_create_job`. This pair accompanies `relone_create_workspace`, the tool for creating a workspace. All three are part of Relativity, the plugin in the Claude marketplace whose listed uses include managing workspaces in RelativityOne.